**Q: We're 12 devs about to use Claude Code through our Claude Console API org. What rate limits should we plan for?**

A team of 12 falls in the 5-20 user band, where the suggested figures are 100k-150k tokens per minute (TPM) and 2.5-3.5 requests per minute (RPM) for each user. The neighboring bands are useful if your headcount shifts. With 1-5 users, plan on 200k-300k TPM and 5-7 RPM per person. With 20-50 users, the suggestion drops to 50k-75k TPM and 1.25-1.75 RPM per person. Treat these per-user numbers as planning inputs, since Claude Console enforces the resulting rate limits across the whole organization rather than on each developer individually.